Which files must disappear when a Compose-hosted MCP tunnel is retired, and which may remain? For Claude Platform tunnels (research preview; Claude Enterprise has its own removal steps), `docker-compose.yaml` and `config/` are secret-free and can stay when re-provisioning is planned. The `data/` directory holds private keys and certificates and has to go. After running `docker compose down` and archiving the tunnel in the Claude Console, the operator finishes the decommissioning with `sudo rm -rf data`.